Legacy ZDR is the single exception in the data handling status of Claude Managed Agents (beta), and it covers only self-hosted Managed Agents. Otherwise the product, including scheduled deployments that start sessions on a cron schedule, is not eligible for zero data retention (ZDR). Sessions are stateful resources, and their transcripts persist until you delete them. HIPAA has no such exception: Managed Agents is not eligible, and that status applies to all of its sub-features.